Darnell's data team had its own monitoring dashboard fed by Claude Code usage data. It went quiet once the team signed in to the company organization. A teammate set `CLAUDE_CODE_ENABLE_TELEMETRY` to `0` to stop the export entirely, and the export kept running.

Both effects come from the **OTLP endpoint** field in the Enterprise Admin Console. When an administrator fills it in, Claude Code sends OpenTelemetry data only to that collector for signed-in developers. The console's OTLP fields replace the computer's OpenTelemetry address, protocol, resource attributes, and content settings.

Setting `CLAUDE_CODE_ENABLE_TELEMETRY` to `0` on the computer doesn't turn off this export. An administrator turns it off through the console's JSON. One variable on the computer does still count: `OTEL_LOG_ASSISTANT_RESPONSES` set to `0` still applies, with some limits.